Before installing the sandboxes of self-hosted Claude Managed Agents on GKE, check how the cluster resolves DNS, because two setups call for one more line in `cma-values.yaml`. An Autopilot cluster uses Cloud DNS for GKE, and any cluster with that setup takes `gke: {dns: cloudDns}`. A cluster with NodeLocal DNSCache first needs the cluster IP of the `kube-dns-upstream` Service, printed by `kubectl -n kube-system get svc kube-dns-upstream -o jsonpath='{.spec.clusterIP}'`. That IP replaces `<address>` in `gke: {dns: nodeLocalCache, kubeDnsUpstreamIP: <address>}`.